Michael Carpenter's four-tier risk model, which ranks operations from fully autonomous to never autonomous, filtered every tool, operation and decision over the next 90 days of his Feature Factory project, according to the Twilio Director of Product. When chaos validation later tested whether this Claude Code development system would recommend operations that trigger billable API activity, he said, the tier model caught it. Carpenter credited the architecture, which encoded the principle that operations with financial consequences require human approval. His summary: "Trust is architectural, not accidental."